**Our bootstrap server sends a Foundry gateway URL, and Claude Desktop on 3P ignores it. Why?**

One cause to check is origin pinning. When a bootstrap server, the server that delivers configuration to the app, supplies `inferenceFoundryBaseUrl`, that URL must share the origin of `bootstrapUrl`. If the origins differ, Claude Desktop drops the value.

The limit is lifted when `bootstrapOidc` is set. It also doesn't apply when you set the value in an MDM profile, the local configuration file or the Enterprise Admin Console, so moving the key to one of those avoids the restriction.

Consent is a separate condition. By default, a bootstrap-delivered `inferenceFoundryBaseUrl` applies only after the user approves it, unless machine-scoped device management set the bootstrap server's address.